**Q: Does Devin only act when somebody tags it in Slack?**

No. As described in a claude.com article dated July 10, 2026, Devin, Cognition's autonomous AI software engineer, can watch a Slack channel and jump into an issue without being tagged. It can also monitor production and triage a spike on its own. These abilities are part of Cognition's founding bet on agents that run in the cloud for hours, some of which is already in the product. Silas Alberti, Cognition's SVP of Research, said that when Devin gets one of these right, it feels "like a real engineer on the team."